**Q: A colleague told me Claude Cowork can split a big job up and work on several parts at once. Is that right?**

Your colleague is right. Claude Cowork does this with what Anthropic calls sub-agents, one of the key capabilities in the Cowork product guide. Sub-agents are how Cowork breaks a large task into pieces and runs those pieces in parallel, meaning at the same time instead of one after another. The stated purpose is to streamline work. In the guide's own words, sub-agents "Break large tasks into pieces and run them in parallel to streamline work."